Starting the next draft from an organization's own context, and not from a blank page, is the goal of telling Claude two things once: where a staff member's things live and how the organization writes. Nonprofit staff can learn how to do this, along with what memory keeps and what it does not, in Anthropic's webinar "Claude for Nonprofits: A Staff Guide to Making Claude Useful on Day One".